# Decision guide: can this credential use an Agent Proxy secret reference?

A secret reference is the text `secret:<id>` saved on claude.ai in place of a credential's value. The self-hosted Agent Proxy looks up the id in its secrets file and supplies the real value. Four questions settle whether a credential is a candidate.

**Do the sessions go through a self-hosted Agent Proxy?** If they don't, stop here. A reference works in no other session.

**Is the field supported?** These fields accept a reference:

- a bearer header value
- a basic password
- the client secret or private key of OAuth 2.0 client credentials
- the private key of an OAuth 2.0 JWT bearer credential
- an AWS SigV4 secret access key
- a Google Cloud service account key, along with any additional header values saved with it

At save time, Anthropic refuses a reference in any other field. It also refuses other kinds of reference, such as `file:<path>`.

**Does an OAuth 2.0 client credentials setup carry extras?** With additional headers, the form won't save a credential whose client secret or private key is a reference. With a resource or additional parameters, the save succeeds but every request using the credential is refused.

**Would you trust the secret to every credential editor?** Anyone who may edit credentials saved in the organization's settings can point any reference at any entry. That person could have the secret sent, in a bearer header for instance, to each host in the entry's `allowed_hosts` list. Nothing in the file records what kind of secret an entry holds. A secret that fails this test stays out of the file.

When all four answers are favorable, find someone who can save it. That takes organization-wide permission to manage Claude Tag, the Slack integration, since permission over a single Slack channel isn't sufficient.